**Sort choices for project-scoped and date-range requests**

A user activity request limited to one project through a `project_id` filter can rank members by just three metrics: `last_activity_date`, `chat_metrics.message_count` or `chat_cowork_unified_metrics.chat.message_count`. Two further limits hold with or without that filter. Sorting on `last_activity_date` needs a date range begun with `starting_date`, and sorting on any `chat_cowork_unified_metrics` value needs Chat and Cowork unified to be available. These conditions govern the `order_by` parameter of List User Activity, `GET /v1/organizations/analytics/users`, a beta Claude API endpoint for Claude Enterprise organizations holding a `read:analytics` key.